`events/list` is the discovery method of MCP Events, the Beta extension of the Model Context Protocol for subscribing to upstream events. A client calls it to get the server's event types. Every event type has four parts: a `name`, an `inputSchema` that describes the subscription arguments, a `payloadSchema` that describes the data it delivers, and `delivery`, the delivery modes (poll, push or webhook) that it supports.